**Resuming and deduplicating MCP events**

An MCP client that crashes or loses its connection needs to resume, and it may then see the same event twice. SEP-3415, the Events extension created 2026-10-05, leaves that handling to the client: the protocol itself does not promise ordering, exactly-once delivery or transactional consistency, and logical clocks, sequence numbers and cross-subscription ordering rules are absent. To continue from the last known position, the client uses a cursor, an opaque server-managed string. To detect and drop repeats within one subscription, it compares each event's `eventId`.